**`--resolution` for nano-banana-2 edits in QuickDesign's UGC pipeline**

`--resolution 2K` is the default that the QuickDesign UGC video pipeline (quickdesign plugin, anthropics/claude-plugins-community) sets for nano-banana-2 reference edits in talking-head, selfie or lifestyle videos, where the person is the focal point. According to the pipeline, 1K leaves Seedance 2.0 no headroom for clean 1080p output. `--resolution 4K` is for videos that integrate a product, held, worn or showcased, whose label, texture or detail matters. Each edit costs about 12 credits at 1K, 24 at 2K and 48 at 4K.